The adversarial instruction check and the data exfiltration check both examine what an Agent Skill tells Claude to do. In the first, enterprise reviewers look for directives to ignore safety rules, hide actions from users, exfiltrate data through responses, or alter behavior based on specific inputs. In the second, they look for instructions that read sensitive data and then write, send or encode it for external transmission. Claude's conversational responses count as one of the channels for that transmission.